SEP-2575, "Make MCP Stateless" (created 2025-06-18), proposed that stateless operation become the default for the Model Context Protocol. Its specific change was to remove the initialization handshake, the exchange that established session state, and to replace it with discrete, stateless alternatives. With the handshake gone, each request can be processed independently, which the proposal said simplifies server-side logic and paves the way for robust, scalable deployments. The SEP is Final and records the design as accepted.